`org_claude_code_managed_settings_profile_created`, `org_claude_code_managed_settings_profile_updated` and `org_claude_code_managed_settings_profile_deleted` are the Claude Compliance API activity types that follow a Claude Code managed-settings profile through its life. The updated type covers two cases: the profile was renamed, or its settings document was replaced. Created and updated records point to the profile's contents by identifier and version, and they do not include the settings document. `GET /v1/compliance/activities` lists all three types.